Fast mode for Claude Opus 4.8 was marked as deprecated in Anthropic's changelog on October 30, 2026. Fast mode is the feature that a request turns on with the setting `speed: "fast"`. The changelog entry, titled "Fast mode for Claude Opus 4.8 ends on November 30", gives November 30, 2026 as the end date for fast mode on that model and names Opus 5.5 as the model to migrate to.